**Q: Signing in to Claude Desktop on 3P with Microsoft Foundry, I've seen both `AADSTS650057` and `AADSTS65001`. Aren't those basically the same error?**

They concern the same permission but need different fixes. Both are handled on the app registration, under **App registrations** in the Microsoft Entra admin center.

`AADSTS650057` means that the `user_impersonation` permission is missing from the app registration. Add it under **API permissions**.

`AADSTS65001` means that neither an administrator nor the user has consented to `user_impersonation`. Select **Grant admin consent** on the **API permissions** page. If your tenant allows user consent, the user can accept the consent prompt instead.